A meeting-prep tool routes work among several Claude models on the Claude API and uses its own script to cut old messages from long chats. The developer would prefer an API-generated summary, provided every model in the router supports it.

On-demand compaction fits: a Messages API request with `"compaction": {"type": "summarize"}` and the `compact-2026-09-04` beta header returns a summary block that replaces older messages. On the Claude API it is in beta for:

- Claude Fable 5.2, Fable 5.1, Fable 5
- Claude Mythos 5.2, Mythos 5.1, Mythos 5, Mythos Preview
- Claude Opus 5.6, Opus 5.5, Opus 5, Opus 4.8, Opus 4.7, Opus 4.6
- Claude Sonnet 5.6, Sonnet 5.5, Sonnet 5, Sonnet 4.6
- Claude Haiku 5.5

The router should use it only with these models. Cloud platforms have their own lists.